**Haiku 4.5 with `top_k`: still allowed?** And Opus 4.5? Somebody told me the whole 4.x family lost sampling controls.

That overstates it. On Claude API version `2023-06-01`, Claude Haiku 4.5, Claude Sonnet 4.6 and Claude Opus 4.6 all accept `temperature`, `top_p` and `top_k`. Claude Opus 4.5 accepts them too, until it retires on 2027-01-22. The cutoff in the Opus line is Claude Opus 4.7, which returns a 400 for any request that carries one of them, as do later Opus models.

Two limits apply. API version `2026-10-21` rejects the three parameters on every model, these four included. And the `anthropic` Python SDK 1.x has no keyword arguments for them, so an ordinary call that depends on one sends it as, for example, `extra_body={"temperature": 0.2}`.